CI jobs on GitHub Actions can reach the Claude API with an Anthropic access token that is short-lived. Getting one takes two steps. First the run obtains a signed identity token from the issuer that GitHub hosts at `https://token.actions.githubusercontent.com`. Next it trades that identity token for the Anthropic access token, which is the credential used on API calls. The Claude Platform feature that performs this trade is Workload Identity Federation, abbreviated WIF.